A Content Credential is signed provenance metadata that is attached when Claude generates a supported file type, such as a PNG or JPEG. It follows the open standard of the Coalition for Content Provenance and Authenticity (C2PA), which is used across the industry to record information about where content came from. When this signed metadata label is present, it signals that the file was processed by Claude. Format conversion, re-saving, or screenshots can strip the metadata from a file.